**Does running unattended change which event I should start with?**

*I have a rule of thumb for Claude Managed Agents sessions and wonder whether cron-fired runs need a separate one.*

Keep the rule you have, because scheduled deployments (beta, `managed-agents-2026-04-01`) use the same default as sessions. Ask what the run is for. When the job is a single deliverable, such as the weekly report, a compliance scan's findings file or a dataset, put a `user.define_outcome` event in `initial_events` along with a drafted starter rubric, which gives the grader an artifact to score. When the run is conversational or has no checkable output, begin with `user.message`. Runs whose work is changing records in outside systems, like closing tickets, also begin with `user.message`.